The /setup-zoom-mcp skill in the partner-built Zoom plugin for Claude lists five items as its output. They are a recommended MCP strategy, connector expectations, hybrid boundaries, risks and setup notes, and relevant skill links. One item carries a condition: the hybrid boundaries are included if REST is also required alongside MCP.